**Parsing a response prefilled with "{"**

A "{" prefill, meaning a final assistant message that ends in an opening brace, makes Claude continue from just after that brace. The text returned therefore lacks the "{", and it must be added back before parsing. In Python, with `message` holding the reply text:

```python
output_json = json.loads("{" + message[: message.rfind("}") + 1])
```

The slice also drops anything after the last "}". Prefill is accepted only on the legacy Claude Haiku 4.5 (`claude-haiku-4-5`); current Claude models return a 400 for it.